**Q: Long replies get split in the Claude Code iMessage plugin because iMessage caps message length, correct? Can I tune it?**

The cause is different: iMessage has no length cap, and the plugin splits text for readability. You can tune it with `/imessage:access set <key> <value>`, which accepts the keys `textChunkLimit`, `chunkMode` and `mentionPatterns`.

`textChunkLimit` is the split threshold and defaults to 10000. `chunkMode` picks the split strategy: `length` cuts exactly at the limit, while `newline` prefers paragraph boundaries. This command lowers the threshold:

```
/imessage:access set textChunkLimit 5000
```